Frost warnings for an orchard-management app come from an agent that wakes on a timer and checks weather services. The company accepts Claude API calls only from its approved addresses, so the developer assumes the agent is fenced in by the same list and skips further network setup.

That assumption is wrong. IP allowlisting (beta; for Managed Agents, first-party Claude API only) covers the requests your organization sends, and the agents themselves fall outside it. A Claude Managed Agents (beta) session in a cloud environment has no IP address to add, and this stays true when a scheduled deployment starts the session.

What the agent can reach is a separate setting. Set the environment's `networking.type` to `limited` and allow only the hosts the agent needs. If the agent uses `web_fetch` or `web_search`, give each tool an `allowed_domains` list too.